Picking a role for a new member of a Claude Console organization starts from what the person needs beyond the Playground, which every role includes. Someone who needs Claude Code gets `claude_code_user`. Whoever looks after API keys gets `developer`, and whoever handles billing gets `billing`. A member who needs nothing extra stays at `user`. For a person who needs all three extras, or who has to manage other users, the role is `admin`.